Every morning, a finance manager named Helen opens Claude Cowork and retypes the same reminder: she works in corporate finance and wants the numbers before the commentary. She also has a recurring run that happens without her, and she has no chance to type the reminder there.

Global instructions handle both cases. They are a standing brief that Helen writes once, in Settings, and Claude references them during every session. That covers every chat she opens and every scheduled task, which is a recurring run she has set up. To write the brief, she opens Settings in Claude, searches for "instructions", and selects **Instructions for Claude**. If a separate field named **Global instructions** is also listed, she uses that one for Cowork tasks. After she saves, the reminder no longer has to be typed into each conversation.